**A strong model decides, faster ones look things up**

Nikolai's lending-operations agent uses Opus 5.5 with a thick policy handbook for every step, even for pulling simple dates out of a file, one turn at a time. Decisions arrive slowly.

He can split the work with subagents on the Claude API, which on the Messages API are separate requests with their own `messages` arrays. The Claude Cookbook's latency guide, published November 2, 2026, used this pattern for an insurance claim. Opus 5.5 was the main agent making the decision, and three faster, cheaper Haiku 5.5 subagents each looked up one fact from the claim record side by side. Only Opus 5.5 received the underwriting manual, since the subagents just retrieved facts. Every request ran at low effort, and the answers were checked to confirm accuracy didn't degrade.

Nikolai should likewise keep the handbook with Opus 5.5 and grade results against known answers.